A `ToolSearch` hit can appear twice, as the discovery file of the build-connector skill in Anthropic's Small Business plugin points out. One result is the business owner's own entry for the connector, and the other is the plugin's registration, named in the form `small-business:<name>`. The two results represent a single connector. The skill tells Claude to use whichever entry is authorized, and to choose the owner's entry if both are authorized.